A fault in the TLS certificate chain behind an LLM gateway's address can break Claude Desktop on third-party (3P), and so can the lack of a client certificate. These two causes account for the group of gateway problems known as certificate errors. Messages in this group include `Unable to connect to API (INVALID_PURPOSE)`, for a chain certificate that isn't valid for its purpose, and `Unable to connect to API (EPROTO)`, which can come from an absent client certificate.